The Zoom plugin's granular scopes reference, a file in Anthropic's knowledge-work-plugins repository that maps Zoom API endpoints to OAuth scopes, lists five Roles endpoints that act on roles themselves. Their base scopes are:

```
Create a role             role:write:role
Get role information      role:read:role
Update role information   role:update:role
Delete a role             role:delete:role
List roles                role:read:list_roles
```

Besides the base form, each of the five is also listed with an `:admin` suffix and with a `:master` suffix.